**I switched to a model alias to pick up newer structured outputs behavior, but the responses look the same. What did I miss?**

*My code sends a JSON schema on every Claude API call. I assumed an alias would carry me forward to the latest release.*

An alias won't do that for a request that has a schema. When a structured outputs request runs on Claude Mythos Preview or a model with a version number of 5.5 or lower, such as Claude Sonnet 5.5, a model alias leaves it on those earlier models. Only two things move it to a model later than Claude 5.5: naming that later model in the `model` parameter, or naming it in a `fallbacks` entry for server-side fallback. To get the later model's behavior, write its name explicitly in one of those places.